**Getting a true/false grade with a reason for each RAG answer**

To grade a retrieval augmented generation (RAG) system's answers automatically and still see why each passed or failed, one model can judge another model's output against a reference. The judge writes its reasoning inside `<explanation>`, sets `<is_correct>` to true or false, and wraps both in `<content>`:

```xml
<content>
<explanation>The Generated Answer is incorrect because it misses a critical element ...</explanation>
<is_correct>false</is_correct>
</content>
```

This comparison of a Generated Answer with a Correct Answer is the end-to-end evaluation from the July 2, 2024 Claude Cookbook guide "Retrieval augmented generation", recorded with Claude 3.5 Sonnet judging answers from Claude 3 Haiku.